The Claude Agent SDK demos in Anthropic's `anthropics/claude-agent-sdk-demos` repository have two prerequisites. The first is a runtime: Bun, available from https://bun.sh, or alternatively Node.js 18+. The second is an Anthropic API key, which you can get at https://console.anthropic.com. Each demo's own directory holds its specific setup instructions. The demos are for local development only and should not be deployed to production or used at scale.